A personal review queue is a living artifact kept by a Claude Code team engineer who reviews a lot of critical changes. It lists every change waiting for that engineer's review and shows each change's before-and-after states, including small videos of the UX flows. According to Kevin Martin's December 16, 2026 claude.com article, Claude keeps the queue current with scheduled tasks (formerly routines, in research preview).